**Shipping a minor or major version of `claude-agent-sdk`**

Some releases of the Claude Agent SDK for Python need a chosen version number. A minor bump, a major bump, or a change that is not a bump of the bundled CLI version are examples. In those cases the version is typed in by hand, as `0.2.0` for instance, without a `v` in front. The entry is made after clicking Run workflow under Actions → Publish to PyPI on GitHub, which corresponds to `publish.yml`. This procedure is the manual release.